# Troubleshooting Claude Desktop on Windows virtual desktops

**Users must sign in to Claude again after every Windows sign-in, and their sessions are gone.**

Claude Desktop's data isn't surviving on a non-persistent virtual desktop (VDI). The same cause explains an empty list of local and SSH sessions in the Code tab, SSH connections that people have to add again, and Desktop being unable to rejoin a task that is still running on a remote machine. Confirm that your profile tool persists all three of these folders under `%LOCALAPPDATA%`:

```text
Claude-Data
Claude-3p
Packages\Claude_pzs8sxrjxfjjc
```

Roaming profiles leave out `%LOCALAPPDATA%` by default, so pair them with a profile container or another tool that persists it. With FSLogix, check what it keeps.

**The Code tab works, but Cowork or a WSL session doesn't.**

Look at nested virtualization. Cowork, the part of the app for longer agentic work, and WSL sessions each use a virtual machine inside the virtual desktop, so both need it. Local, cloud, and SSH sessions in the Code tab don't, and Desktop installs and starts without it. A successful launch therefore says nothing about whether nested virtualization is available.

**Claude in Chrome has stopped working, yet the rest of the app is fine.**

In an organization with IP allowlisting enabled for Claude, this pattern points to `bridge.claudeusercontent.com`. Anthropic tests connections to that host against the IP allowlist by the address they arrive from. A proxy that sends this traffic out through an unlisted address breaks Claude in Chrome and the other features that connect through the bridge, and leaves everything else running.